**Script Walkthrough: A Provisioning Wrapper for MCP Tunnels**

Teams in the Claude Platform research preview of MCP tunnels can wrap the programmatic-access steps of the Docker Compose install in a short Bash script. The version below has three blocks, and it expects `docker-compose.yaml` to be in `mcp-tunnel/` before the last command runs.

```bash
# Block 1: directories
mkdir -p mcp-tunnel/{config,data}
cd mcp-tunnel
sudo chown 65532:65532 data

# Block 2: identifiers
export ANTHROPIC_FEDERATION_RULE_ID=fdrl_...
export ANTHROPIC_ORGANIZATION_ID=00000000-0000-0000-0000-000000000000
# export ANTHROPIC_WORKSPACE_ID=wrkspc_...

# Block 3: identity token, then setup
export ANTHROPIC_IDENTITY_TOKEN=...
docker compose run --rm setup
```

**Block 1** creates `config/` and `data/`, and hands `data/` to UID `65532`. That is the non-root user the containers run as, and it needs write access there.

**Block 2** supplies the two values recorded beforehand: the ID of the Workload Identity Federation rule, which begins with `fdrl_`, and the organization ID. Both must be exported ahead of the setup run. The third line is commented out because it is conditional. Uncomment it when the federation rule is scoped to a workspace that is not the organization's default; otherwise the setup component works in the default workspace. The choice has a visible result: if setup creates the tunnel, the tunnel lands in whichever workspace setup is using.

**Block 3** needs an OIDC JWT issued by this host's identity provider, such as a cloud VM metadata server or SPIFFE. Replace the placeholder with the minting step for your provider. Three things have to be in order for that token: the issuer is registered, the rule's subject is set, and the audience requested at minting time is identical to the audience on the rule. If someone later edits the rule's audience, the minting step in this script has to change with it.